Twenty-nine tools, spread over browser automation, performance profiling, network analysis and debugging, make up the toolset that one Claude marketplace plugin hands to a coding agent. All four kinds of work are carried out against a live Chrome browser. The count of 29 comes from the marketplace listing for Chrome DevTools MCP, which appears there under the title Chrome DevTools.